Every night, a reporting job at Wei's company needs to call a protected Model Context Protocol (MCP) server over HTTP. No person is present, so Wei has been logging in through a browser each evening and copying the token into the job. Meanwhile, the IT administrator, Grace, asks whether the company can manage MCP access for its staff.

MCP's Authorization Extensions are the place to look for both needs. They cover machine-to-machine authorization and enterprise-managed authorization.

The basic MCP flow, built on OAuth 2.1, assumes a user. The MCP client acts on that user's behalf and opens an authorization URL in a browser, where the user logs in and consents. Wei's unattended job is a machine-to-machine case, and Grace's question concerns enterprise-managed authorization. Each should read the Authorization Extensions documentation alongside the MCP Authorization specification, which holds the full requirements.